**Design note: why the hemoglobin exercise pairs coordinates with text**

AI Fluency for Scientists (beta) is a 40-lesson, roughly 3-hour Claude Academy course on approaching scientific work in an AI-fluent way, and it carries no completion badge. Lesson 34, "Push the data capabilities: bring your data together," takes 3 minutes. This note sets out the reasoning behind it.

**The problem.** Many research questions depend on data stored in separate places. A person can join such data by hand, but the work is slow, and so the questions often stay unanswered.

**The claim.** The course holds that AI can reconcile different kinds of data, cope with huge volumes, and work with material that is unorganized, unclean or qualitative.

**The test case.** The learner attaches two open datasets to a chat with Claude. Both describe human hemoglobin, and they share little else:

| Dataset | Where it comes from | What it holds | Form |
|---|---|---|---|
| 3D structure | Protein Data Bank | Atom positions measured by X-ray crystallography | Mostly coordinates |
| Variant notes | UniProt | Curated record of beta chain variants, summarized from published papers | Mostly text |

The beta chain is one of hemoglobin's two kinds of chain.

**The ending.** The exercise continues past the combined view. In the same chat, the learner asks Claude which data to go and collect, requesting three options. For each option Claude is asked to state the question it would answer and the result that would be surprising. The course's reason is that a new view of data already in hand is worth most when it points toward the next piece of research.